**Q: Our managed settings have `allowedMcpServers` set but empty, so I figured people's Claude Code plugins can still register tools. Correct?**

No, an empty list counts. At `tool.register`, the sec-default mod that ships in Claude Code refuses a `user`-tier caller (a plugin a person installed) by name while managed settings hold `allowedMcpServers` at all, empty included. Callers in the organization's `prepend` or `append` tiers are treated differently: their registration continues past the user tier. The failure path follows the same split. If sec-default's hook fails before it passes the call on, a `user`-tier caller is refused and every other caller continues past the user tier.